**Which companies did Anthropic look at for its write-up on testing new models? I remember it being a mix of finance and software.**

The article is "How to evaluate new models: four best practices from six teams," and your memory of the mix is close. It examined Optiver, Rogo, Deloitte, Walleye Capital, Factory, and Box, a group it describes as a trading firm, a hedge fund, a consultancy, and three software companies. Optiver is the global trading firm and Walleye Capital is the hedge fund. The focus was on how each team tests new models against the work it actually does, using evals (evaluations) built from real work, and on how each finds the right balance between quality and cost.